Starting a session for her subtitle-formatting tool, a Ruby developer reaches the `environment_id` argument and has nothing to put in it. She has an agent in Claude Managed Agents but has not yet set up a place for it to work.

That ID comes from an environment, which the Ruby SDK creates with `client.beta.environments.create`. The call takes a `name` and a `config` hash. In the example below, `config` holds the `type` `"cloud"` and a `networking` hash for network access.

```ruby
environment = client.beta.environments.create(
  name: "my-dev-env",
  config: {
    type: "cloud",
    networking: {type: "limited", allow_package_managers: true, allow_mcp_servers: true}
  }
)
puts "Environment ID: #{environment.id}" # env_...
```

The returned environment has an `id` of the form `env_...`, which she passes as `environment_id: environment.id`. Creating it in code suits programmatic provisioning; otherwise, version-controlled files synced with `ant apply` are recommended.